When a competition theorem, specialized to the zeta function ζ, turns out to state a famous open problem, the proof of that theorem contains a gap. That is the rule behind the warning sign that Anthropic's math-olympiad skill (repository anthropics/claude-plugins-official) rates as the "Most reliable red flag". The skill phrases the test as a question about the Riemann hypothesis, "Does this prove RH?", and lists it second among its "five things that change outcomes".